After a university lab wound down its pilot project, its systems administrator, Lena, tried to remove the project's access group with Terraform, and Terraform refused.

That refusal is the default behavior of the `anthropic_rbac_group` resource in the Anthropic Terraform provider (public beta). The resource has one optional argument, `deletion_protection`, a Boolean that defaults to `true`. While it is on, Terraform will neither destroy nor replace the RBAC Group (role-based access control group), because either action deletes the group.

Removing the group takes two steps, in order. Lena first sets the argument to `false` and applies that change on its own:

```terraform
resource "anthropic_rbac_group" "example_rbac_group" {
  name                = "Engineering"
  deletion_protection = false
}
```

Only once that apply has gone through can she destroy or replace the group.